# How to turn on Claude Code fast mode and control how long it lasts

Fast mode makes a supported Opus or Fable model in Claude Code respond faster at a higher per-token price. These steps do not cover Google Cloud: on Agent Platform or Claude Models on Google Cloud (Anthropic managed), both `/fast` and `fastMode` behave differently.

**1. Toggle it by hand.** Type `/fast`, press Space until it shows the state you want, and press Enter. If you work in the VS Code extension, run the **Toggle fast mode** command.

**2. Or set it in your user settings file.** On a model that supports fast mode, add:

```json
{
  "fastMode": true
}
```

Fable 5.2 needs one more step. The setting alone does nothing on that model until you run `/fast` while Fable 5.2 is the model in use.

**3. Decide whether it carries over.** On the Anthropic API, fast mode that you enable in an interactive session stays on in later sessions on a supported model by default. Fable 5.2 keeps it only if you turned it on while using Fable 5.2. If you want fast mode to reset each session, configure per-session opt-in.

**4. Pass it at launch for non-interactive runs.** To use `/fast` in non-interactive mode outside a cloud session, the session has to start with fast mode in its `--settings` value. This command runs a single prompt on Opus 5.5 in fast mode:

```bash
claude -p "Summarize this project" --model claude-opus-5-5 --settings '{"fastMode": true}'
```

Any toggle you make after that launch changes that one session and no others.